Faster research does not change who makes the call. A small business owner who uses AI to speed up information gathering still holds the expertise and still decides, using personal business judgment. This division of roles, with AI as an accelerator and the owner as decision-maker, is one of the key takeaways of the research lesson in Claude Academy's AI Fluency for Small Businesses course.